**`count_tokens` before every request: where the mismatch error lands**

`/v1/messages/count_tokens` receives the edited history earlier than `/v1/messages` whenever a harness (the application code that manages a conversation) counts tokens ahead of each call. On Claude API models with preserved thinking, such as Claude Haiku 5.5 or Claude Fable 5.2, both endpoints check that each replayed thinking block still matches the system prompt, tools and messages before it. With `prefix_mismatch_behavior` set to `"error"`, the prefix-mismatch 400 therefore comes back from the counting call, ahead of the Messages call.